Lower dependability and broken tools are the risks of refusing Claude's requests to one portion of a host while leaving the rest reachable in Claude Tag. An administrator who wants that split for `uploads.example.com` would be blocking only part of a host, restricting a block domain entry (a Claude Tag Bundle's refusal rule) from its default of all ports, methods, and paths. The beta Claude Tag API that manages these entries serves only Claude Enterprise organizations.